**Q: Ways to reach Claude inside Slack?**

A: Anthropic listed three when it introduced Claude in Slack on October 1, 2025. Direct messages let you start a private conversation with @Claude for one-on-one help with research, writing or analysis. The AI assistant panel opens when you click the Claude icon in Slack's AI assistant header from any channel, and it lets you use Claude without interrupting ongoing conversations. Thread participation means adding Claude to any thread by mentioning @Claude, after which Claude drafts a response based on the conversation context that you can review before sharing.